**Are the version and beta headers mandatory when deleting a service account's workspace membership?**

Neither is mandatory. The Claude API's Delete Service Account Workspace Member endpoint (`DELETE /v1/organizations/workspaces/{workspace_id}/service_accounts/{service_account_id}`) accepts two optional headers. `anthropic-version` is a string, and `anthropic-beta` is an array of AnthropicBeta values.

If you choose to send the version header, in curl it looks like this:

```bash
-H 'anthropic-version: 2026-10-21'
```

Authentication is a separate matter and isn't optional. The request must carry an OAuth access token with the `org:admin` scope, sent in the `Authorization: Bearer` header. You get it from `ant auth login --scope org:admin` or a workload identity federation rule, and Admin API keys are not accepted.